Asking Claude "what were we working on last week?" is Anthropic's suggested way to see what it remembers across a user's existing chats and connected tools. Before asking, the user enables a feature in the Claude app's Settings and, during initial set-up, can allow Claude to build its recollections from past chats. That feature, introduced on September 11, 2025, is memory.